**Unsupported schema constraints in Rust**

*My generated schema has constraints like `minimum`, which I hear the Claude API doesn't support. I'm on the Rust SDK. Is deleting them by hand my only option?*

There is a helper for this. Run the raw schema through `anthropic::json_schema::transform()` before you send it. The function takes constraints that the Claude API does not support and moves them into the field descriptions.

This matters because structured outputs, the feature that makes Claude's response follow your JSON schema, rejects unsupported schema features with a 400 error. `minimum` is one of the constraints the API doesn't support. With a raw schema, the transform is a step you call yourself ahead of the request.